**Porting our Claude Managed Agents environment setup from Python to Go and PHP. Are the networking field names just camel-cased?**

Not uniformly, and the MCP flag is the one to watch. These are the names for the cloud environment's networking fields in the Managed Agents beta, by SDK:

| Python | Java | PHP | C# | Go |
| --- | --- | --- | --- | --- |
| `allowed_hosts` | `allowedHosts` | `allowedHosts` | `AllowedHosts` | `AllowedHosts` |
| `allow_package_managers` | `allowPackageManagers` | `allowPackageManagers` | `AllowPackageManagers` | `AllowPackageManagers` |
| `allow_mcp_servers` | `allowMcpServers` | `allowMCPServers` | `AllowMcpServers` | `AllowMCPServers` |

For the first two fields, Java matches PHP and C# matches Go. The third is spelled differently in all four: your targets, PHP and Go, capitalize `MCP` fully, whereas Java and C# write `Mcp`.